Outside contributors send most of the patches to Kenji's open-source static site generator, and they work from their own copies of the repository. He set up automatic Claude reviews for new pull requests. Reviews appear for his own branches, but the outside patches get nothing, and the run list shows no trace of an attempt.

This is how the GitHub trigger on a Claude Code cloud scheduled task (formerly a routine, currently in research preview) behaves. Pull requests that come from forks don't start sessions. The skipped event also isn't recorded in the task's **History** list, so the empty list doesn't mean the trigger is broken. When a pull request fails to start a run, Kenji should first check whether it came from a fork, then whether it's a draft, and, because his repository is public, whether the author and whoever caused the event both have write access.